Midway through a workday, a game developer finds that `/advisor` is unavailable in Claude Code. Her gateway administrator has just fixed the upstream so that it accepts the advisor tool, yet her open session still won't offer it.

Claude Code remembers certain rejections until it exits. After an upstream behind an LLM gateway rejects the advisor tool type or the advisor's `anthropic-beta` value, Claude Code omits it from requests to the same base URL, and `/advisor` stays unavailable until Claude Code exits. She needs to exit Claude Code and start it again.

Effort follows a similar rule with a different scope. Once an upstream rejects the `output_config.effort` field or its `anthropic-beta` value, Claude Code leaves both out of requests for the same model, again until Claude Code exits.